To spot failed browser actions, a tax-form downloader for bookkeepers searches each reply's text for the word "error", and it misses failures worded any other way.

The result block already says so. In a manual loop for the browser toolset (beta, Python and TypeScript SDKs), Anthropic's example runs a turn's calls one after another and reads `is_error` on each block returned by the driver's `tool_result` method, which in TypeScript is `await browser.toolResult(call)`. An error result sets a `failed` flag, created fresh for each turn, and the remaining calls get the "not executed" answer.

```typescript
let failed = false;
for (const call of calls) {
  if (failed) {
    results.push({
      type: "tool_result",
      tool_use_id: call.id,
      toolset_name: call.toolset_name,
      content: "Not executed: an earlier action in this turn failed.",
      is_error: true
    });
    continue;
  }
  const result = await browser.toolResult(call);
  failed = result.is_error === true;
  results.push(result);
}
```

Python's check is `failed = bool(result.get("is_error"))`. A `ToolsetUsageError` isn't returned as a result; it reaches the caller.